**Q: Quick one: Python snippet for turning a self-hosted Managed Agents `work` item into container env vars?**

For an item yielded by `client.beta.environments.work.poller()`:

```python
import os

env = {
    "ANTHROPIC_SESSION_ID": work.data.id,
    "ANTHROPIC_WORK_ID": work.id,
    "ANTHROPIC_ENVIRONMENT_ID": work.environment_id,
    "ANTHROPIC_WORK_SECRET": work.secret,
}
if "ANTHROPIC_BASE_URL" in os.environ:
    env["ANTHROPIC_BASE_URL"] = os.environ["ANTHROPIC_BASE_URL"]
```

Watch the two `id` fields, which are easy to swap. The session ID is nested under `data`, whereas the top-level `id` identifies the work item. The environment ID comes from `work.environment_id`, and `ANTHROPIC_BASE_URL` doesn't come from the item at all; you pass it through unchanged. The secret is for this session's container alone and stays out of logs. `ANTHROPIC_ENVIRONMENT_KEY` is missing on purpose, since it grants access to every session in the environment.